**Change checklist: enabling a newer model on Google Cloud**

Use this checklist for a self-hosted Claude Managed Agents server whose `inference.provider` is `vertex`, which sends model calls to Claude Models on Google Cloud (Google managed). It covers a model that is newer than the server's release. Every step also applies to `foundry` (Microsoft Foundry).

1. **Confirm the provider value.** The steps differ elsewhere. A server on `anthropic` (the Claude API) or `bedrock` (Amazon Bedrock) usually needs no change, and a server on `gateway` (a model gateway that you run) takes the model in `model_map`.
2. **Find out which ID your account uses for the model.** Agent definitions refer to models by Claude API ID, and the server translates that ID for the provider.
3. **Add the model to `model_id_overrides`.** On `vertex` and `foundry`, this setting is how the server gets a model that its release predates.
4. **Don't skip step 3 when the IDs match.** An account that uses the Claude API ID still needs the override, with that ID mapped to itself.
5. **Decide about `system.message` events.** They are off by default for a newer model, on `vertex` and on every other provider. Look at the `system_message_supported` setting of model entries before enabling them.
6. **Restart the servers,** since a setting has changed.
7. **Run a turn with the model.** The log line containing `upstream credential resolved` shows only that the server found a credential. If the account doesn't have the model enabled, the first turn that uses it produces a `session.error`.